**Reading a settings file line by line: self-hosted Claude Managed Agents behind an InvokeModel gateway**

The settings below send model calls from a self-hosted Claude Managed Agents server to a model gateway that you operate. This gateway accepts Amazon Bedrock's InvokeModel format and checks one long-lived key.

```yaml
inference:
  provider: gateway
  gateway:
    url: "https://llm-gateway.example.com/v1/model/{model}/invoke"
    format: bedrock-invoke
    model_map:
      claude-sonnet-5: "us.anthropic.claude-sonnet-5"
  credentials:
    supplier: env
    env: { var: LLM_GATEWAY_KEY }
    send_as: { header: x-api-key }
```

**`url`** is the gateway's model route, and `{model}` marks the place for the model ID. For `bedrock-invoke` it must use `https://` and finish with `/invoke`. The other formats differ: a `vertex-raw-predict` URL ends in `/{model}:rawPredict`, and an `anthropic-messages` URL is the complete Messages route without a placeholder.

**`env`** holds the name of an environment variable. The key's value never appears in these settings. On Kubernetes, that name is built from capital letters, digits, and underscores, and the server chart turns down any name that it or the server uses for something else, such as `HTTPS_PROXY`.

**`send_as`** selects the header that carries the key, here `x-api-key`. Delete the line and the server sends `Authorization: Bearer <key>`.

The value reaches the server from outside the file. In the Compose stack, you pass the variable to the server. On Kubernetes, you store the key as `LLM_GATEWAY_KEY` in the `cma-server-upstream` Secret, and the chart hands the variable to the servers. Do this ahead of `helm install` or `helm upgrade`, because a new server pod doesn't start while the Secret lacks the key. A server values file with `earlierNames: true` gives the Secret another name.